**An "access denied" finding that may clear by itself**

Being denied access to a repository sounds permanent, yet marketplace validation in the Claude Enterprise Plugins API classes `marketplace_repo_access_denied` as transient, so resending the same request later might work. The class also covers four host conditions (`marketplace_host_rate_limited`, `marketplace_host_server_error`, `marketplace_host_timeout`, `marketplace_host_unreachable`), along with `marketplace_sync_transient_fetch_budget_exhausted` and `marketplace_validate_network_error`. An eighth code, `marketplace_validate_deadline_exceeded`, usually belongs here too, though not in every case. Retries count against the limit of 10 validations a minute for each organization.